**"Enable computer use" is grayed out in Claude Desktop settings. Why?**

A missing or grayed-out toggle calls for three checks. First, confirm the plan and platform requirements. Computer use in the Code tab works on macOS (14 or later) and Windows for Pro, Max, and Ultra plans. For Team and Enterprise it's in public beta and needs Claude Desktop v18.33141.0 or later plus an Owner turning it on in **Organization settings > Capabilities**, and some organizations can't turn it on. Second, update the app and restart it. Third, if you're on Enterprise with a custom role, ask an Owner to give that role access to computer use.